Setting up a pipeline for dozens of generated security fixes, a build engineer wants an order of checks that weeds out bad ones cheaply. Anthropic's guide "Using LLMs to secure source code" (May 27, 2026), written for use with Claude Opus, describes a ladder of four checks, starting with the cheapest. First is build: the patch compiles and the new tests pass. Second is trying to reproduce: the original proof of concept (PoC), the demonstration that triggered the bug, should stop working, which catches ineffective patches. Third is checking for regressions: the original test suite still passes, which catches broken or over-restrictive patches. Fourth is re-attack: a fresh discovery agent, one that hunts for vulnerabilities, runs an adversarial check, which catches incomplete patches.